**How to Pick a Route into the Claude Marketplace as a Company**

A company has three ways to join the Claude Marketplace: publish a plugin, list an agent or product, or join the partner network. Choosing among them starts with what the company offers.

**Step 1: Name the offering.** Decide whether it is an app, data set or tool that Claude should connect to, a piece of Claude-powered software for sale, or expert help with adopting Claude.

**Step 2: Match it to a route.**

- A connection between Claude and an app, data or a tool is a plugin, so the route is to publish a plugin.
- Claude-powered software that customers purchase belongs with agents and products, so the route is to list it.
- Consulting partners and system integrators in the marketplace come from the Claude Partner Network, so a firm of that kind joins the network.

**Step 3: For a plugin, read existing listings.** Each one states in a line what the plugin does. Google Drive's covers searching, reading and uploading files. Gmail's covers drafting replies, summarizing threads and searching the inbox. Google Calendar's covers managing a schedule and coordinating meetings.

**Step 4: Note how plugins are displayed.** Those three Google plugins sit on the "Most popular" list. A second list, "Trending now," shows the week's fast-growing plugins. Goony appeared on it, a plugin that plans someone's whole week (classes, deadlines, gym, shifts, plans with friends) from their chat with Claude.